**Porting a workspace admin tool from Python to Java and PHP. `client.organization.workspaces` doesn't carry over as written. What's it called in the other Anthropic SDKs?**

The Admin API workspace endpoints sit under the same two names, organization and then workspaces, but each language spells the path its own way:

- Python and the general SDK form: `client.organization.workspaces`
- Java and Rust: `client.organization().workspaces()`
- PHP: `$client->organization->workspaces`
- C# and Go: `client.Organization.Workspaces`

For your Java port the two names are method calls with parentheses, and for PHP they are reached with arrows. Whichever SDK you use, these endpoints require Admin API credentials, and a key scoped to a single workspace doesn't work.